**Forum thread: "My Claude retry pays to cache the same 100,000 tokens twice"**

**Question.** My Python app keeps a long cached conversation on `claude-opus-5-5`. When a request is refused, I resend it to `claude-opus-4-8` and get charged for caching everything again. Is caching broken?

**Answer.** Caching is working as designed. No two Claude models share a prompt cache, so your retry writes the conversation into the cache of `claude-opus-4-8`, and writes are priced above reads. Fallback credit, a Messages API beta, was made to take away that repeat charge. Route both calls through one helper and hand the refusal's token to the second call:

```python
client = anthropic.Anthropic()


def send(model, messages, token=None):
    return client.beta.messages.create(
        model=model,
        max_tokens=1024,
        cache_control={"type": "ephemeral"},
        messages=messages,
        fallback_credit_token=token or anthropic.omit,
        betas=["fallback-credit-2026-07-01"],
    )


response = send("claude-opus-5-5", messages)
details = response.stop_details
if details and details.type == "refusal":
    token = details.fallback_credit_token
    response = send("claude-opus-4-8", messages, token)
```

The check on `details` comes first so that `details.type` is read only when `stop_details` is set. The retry has to be the same request and must go out within 5 minutes.

**Follow-up.** How much will I save?

**Answer.** Take a hypothetical fallback model that charges $5 USD per million input tokens. Re-caching your 100,000 tokens would cost $0.625 USD without the token and $0.05 USD with it. Treat those as example figures, because the price of a cache read differs between models. The token also discounts only what the first model read from its cache, so the refused request and the rest of the retry stay at normal prices.